On a Monday morning, the engineer who maintains a real-estate agency's mobile app hears that an agent could not open a Zoom walkthrough as host. The app is written in React Native with `@zoom/meetingsdk-react-native`, and a failure code came back from the start call:

```tsx
const zoom = useZoom();

await zoom.startMeeting({
  userName: 'host-name',
  meetingNumber: '123456789',
  zoomAccessToken: '<ZAK>',
});
```

One cause to check is the ZAK, the token passed as `zoomAccessToken`. According to the start-meeting example in the partner-built Zoom plugin of Anthropic's knowledge-work-plugins repository, `zoom.startMeeting` returns a native start failure code when the ZAK is missing or has expired. Both cases give that kind of result, so she checks two things: that the app passed a ZAK at all, and that the one it passed was still valid when the agent pressed start.